Sketching a help-desk product for apartment movers, a developer draws three separate channels between his app and the autonomous assistant: one for what the customer types, one for what a tool returned, and one for progress notices. In Claude Managed Agents, a beta feature, those three share a single concept called events. Events are the messages exchanged between an application and the agent. A user turn, such as "reschedule my pickup to Tuesday," is an event. A tool result is an event too, and so is a status update. He can redraw the three channels as one exchange of events between his app and the agent's session, which is the running agent instance doing the task. The responses from the agent can be streamed back to the app.